# Deciding Whether a Task Suits the feature-dev Plugin

The Feature Development Plugin (`feature-dev`) lives in Anthropic's `claude-plugins-official` repository on GitHub. Sid Bidasaria wrote it, and its README lists the version as 1.0.1. The plugin adds the `/feature-dev` command, which runs a guided workflow of seven phases: it explores the codebase, asks clarifying questions, designs an architecture, implements the feature and reviews the result. Three questions, drawn from the README's guidance, settle whether to run it.

**1. Is the setup in place?** The README names three requirements. Claude Code must be installed. The project needs a Git repository, which is required for code review. The project must also have an existing codebase, because the workflow assumes there is existing code to learn from.

**2. Does the task match a recommended case?** The README suggests the plugin for:

- new features that touch multiple files
- features that require architectural decisions
- complex integrations with existing code
- features whose requirements are somewhat unclear

**3. Does the task fall into an excluded case?** The README says not to use the plugin for:

- single-line bug fixes
- trivial changes
- well-defined, simple tasks
- urgent hotfixes

When the requirements are met and the work matches the first list rather than the second, the full workflow starts with a single command:

```bash
/feature-dev Add rate limiting to API endpoints
```

Unclear requirements count in favor of the plugin, since somewhat unclear features appear among the recommended cases. A task that is both simple and already well defined belongs on the excluded list.